`user.define_outcome` events cannot overlap within a Claude Managed Agents (beta) session, since just one outcome (a rubric-graded goal) is active at a time. To chain outcomes, the client holds the next event until the current outcome emits its terminal `span.outcome_evaluation_end`, meaning a `result` of `satisfied`, `max_iterations_reached`, `failed` or `interrupted`. Two session states also block the event: a chained `user.define_outcome` gets a 400 when the session is waiting on the client at `stop_reason: requires_action`, or when it is paused at its session budget with `budget_reached`.